Knitting patterns uploaded to a craft marketplace need their stitch abbreviations standardized, a job that involves no browsing. The developer has an agent body with `name` and `model` filled in, and a blank after `"tools":`.

Claude Managed Agents (beta `managed-agents-2026-04-01`) fills that blank with one toolset entry. It goes in the agent's `tools` array in the `POST /v1/agents` body:

```json
"tools": [
  {
    "type": "agent_toolset_20260401",
    "default_config": { "permission_policy": { "type": "auto" } },
    "configs": [
      { "name": "web_fetch", "enabled": false },
      { "name": "web_search", "enabled": false }
    ]
  }
]
```

`type` selects the agent toolset. `default_config` holds the `auto` permission policy, while `configs` lists tools by `name` and turns off both web tools, which should be on only when the described job needs the web. With `auto`, a call can pause for approval. An unwatched run answers `deny`, and approving every pause with `allow` is never correct.